**Q: There's an odd HTML comment in my PR description that mentions "steward". Does it do anything?**

If it's this marker, it does:

```
<!-- claude-pr-steward-disable -->
```

While a GitHub pull request's description contains that text, PR Steward, the Claude Code feature that works on pull requests, doesn't start on it. Turning PR Steward on for that pull request takes two steps, in this order. First, edit the description and remove the marker. Second, comment on the pull request:

```
@claude steward
```

Post that as a new comment and not as an edit of an earlier one, put the command at the start of a top-level comment, and use an account with write access to the repository.